**I modeled the Compliance API's org type as a strict three-value enum that throws on anything else. That's safe, isn't it?**

It isn't, for two reasons. In the response of `GET /v1/compliance/organizations` in Anthropic's Compliance API, `organization_type` is null for any organization that is not a claude.ai Enterprise organization (`claude_enterprise`), a claude.ai Team organization (`claude_team`) or a Claude Console organization (`claude_platform`). More values can also be added, so the three current strings are not a closed set. Replace the throw with a fallback branch, and handle any value you don't recognize the same way you handle null. The field is optional too, so allow for it being missing.